A desktop-tools developer answered a security questionnaire by chat, yet the resulting risk document still says "deployment unknown". She wants her answers to land in the document itself. The Claude Cookbook's vulnerability detection agent (published April 22, 2026, Python Claude Agent SDK) handles this in its interview turn: the second query of a `ClaudeSDKClient` session passes the owner's answers and asks the agent to refine its earlier draft.

In the sample run, `claude-opus-4-7` had first described the deployment context of the practice CLI `canary` as unknown from the code alone. The refined `THREAT_MODEL.md` then rewrote the system context: `canary` is not network-facing, its input file is fully attacker-controlled (typically received by email or downloaded, then opened by the local user), and it runs as the invoking user with no sandboxing. It concluded that any memory-safety bug yielding control flow means code execution in that user's security context.